Blocked WSL sessions and shell commands with no network access were the effects of giving a computer its first Claude Desktop device profile, as described for v5.11492.0 on 2026-11-12. The WSL block lifted with a machine-wide value of `false` for `disableWslSessions`. The network cutoff hit shell commands in Code on macOS and Linux, on devices whose settings came from Setup. Where it was fixed mattered: when the profile had not replaced the Setup settings, the fix went in Setup, because the same key in the profile would have replaced them. That key was `coworkEgressAllowedHosts`.